After pointing a greeting-card verse generator at `claude-opus-5-6`, its developer finds that requests are rejected. The old Claude Opus 4.1 code compels a call to a rhyme-lookup tool, tunes how varied the output is, and writes the opening words of Claude's reply itself.

Claude Opus 5.6 accepts none of the three, so the Messages API request has to change:

* **Forced tool use:** replace it with `auto`. This applies from Claude Opus 5, 4.8, 4.7, 4.6, 4.5, 4.1, or Claude Sonnet 5.
* **Sampling parameters:** remove them when coming from Claude Opus 4.6, 4.5, or 4.1.
* **Prefilled assistant turns**, where the app supplies the start of the reply: remove them when coming from Claude Opus 4.5 or 4.1.

Claude Opus 4.1 is on all three lists. A project leaving Claude Opus 5 would need only the first change.